Suppose that all turns fail on a self-hosted Claude Managed Agents server, and the log of its model gateway records that part of each request was refused. The remedy is on the gateway's side: bring it into line with the model gateway requirements. The evidence for this cause comes from the gateway's log, so read that log after confirming the address and credential.